At a publishing group, the marketing, finance and sales teams all want to build their own reports. The head of data supports the idea but has three questions. Can a figure be followed back to where it came from? Will each team's work stay apart from the others'? Who gets in?

Prophecy answers these in its description of Prophecy DataGPT, the plugin that brings its data workflows into Claude. It says DataGPT keeps business-built work governed, and it spells out what that means in three parts. The work is traceable to source. It is separated by team. Access is granted by invite or by domain.

Those three properties line up with his three questions. Prophecy lists them among the benefits for data teams and IT, alongside the ability to review and approve AI-built workflows backed by open code in Git.